Three services at a translation agency request JSON from Claude Opus 4.5 through `output_format`, yet during testing for Claude Opus 5.6 only two of them failed. The difference is how each one sends the parameter.

`output_format` is deprecated. Structured outputs, meaning replies shaped by a schema, are configured through `output_config.format`, so code coming from Claude Opus 4.5 or Opus 4.1 should move the value there. Until then, the outcomes vary:

- The quoting service puts `output_format` in the request body. The API returns a 400 error unless the `structured-outputs-2025-11-13` beta header is added.
- The glossary builder passes a schema dictionary in the Python SDK. From v1.0 onward, the SDK raises a `TypeError`.
- The invoice reader passes a Pydantic model to `parse()`. That works unchanged with no beta header, as it does with `stream()`, because the SDK sends it as `output_config`.